A social media video agent built on the Claude API, with the tools `bash` (FFMPEG for video processing), `generate_image`, `text_to_speech` and `post_media`, supports two styles of work. It can run a simple workflow that creates a video and posts it. It can also work interactively, generating a sample image first, getting the user's approval, and then proceeding with video creation.